**Code review: adding URL mode elicitation to an MCP client**

This review measures a Model Context Protocol (MCP) client against SEP-1036 (created 2025-07-22), the proposal that added URL mode elicitation, in which a server sends the user to a browser URL for an interaction outside the client. The proposal is Final and historical, and the current specification governs.

The submitted client declares this and opens every received `url` immediately:

```json
{ "capabilities": { "elicitation": {} } }
```

**Comment 1: capability.** The empty object is the older declaration. SEP-1036 made it a breaking change that clients specify their supported modes, so write:

```json
{ "capabilities": { "elicitation": { "form": {}, "url": {} } } }
```

**Comment 2: URL checks.** Only HTTPS URLs are allowed for URL elicitation, so an `http://` address should not be opened. The client must also validate each URL to prevent Server-Side Request Forgery (SSRF) attacks. The patch does neither.

**Comment 3: consent and domain.** Opening the link on arrival breaks two rules. The client must obtain explicit user consent before opening a URL, and it must clearly display the target domain to the user.

**Comment 4: browser context.** The page must load in a secure browser context that prevents inspection of what the user types.

**Comment 5: recommended additions.** Three items are recommendations for both clients and servers. Log security events for audit purposes, put a timeout mechanism on elicitation requests, and show a clear error message when a security check fails, for example when a URL is refused for not using HTTPS.